Someone who edits an approved query in Claude Data and finds that their saved version has no certified badge may lack permission to certify. Saving is still allowed without that permission, but the badge doesn't carry over to the new version. A person who does hold the permission updates the approved query itself by publishing. These rules govern certified queries, a beta feature covering queries that a data team has approved.